A furniture retailer's support bot runs in a Claude Platform workspace that has its own encryption key in AWS KMS. The developer is now adding a bucket for safety data and has asked the cloud team to let one Anthropic account through the company's block on outsiders. She wonders whether one is enough.

It may not be. For customer-owned storage in Enterprise Frontier Safeguards (EFS), which is in beta, Anthropic assumes your roles from account `804820989669`. A workspace's customer-managed encryption key in AWS KMS is called from a different account, `915198916910`.

If the statement in the resource control policy (RCP) that denies outside principals also covers AWS KMS actions, it has to exempt `915198916910` as well. Her request should list both account IDs under `aws:PrincipalAccount`.